**Are any kinds of data or contracts a dealbreaker for offering Enterprise Frontier Safeguards to customers through Amazon Bedrock?**

Two restrictions relate to health data. The first concerns traffic: don't use Enterprise Frontier Safeguards (EFS) for anything that includes protected health information (PHI). Holding a Business Associate Agreement (BAA) with your cloud provider creates no exception to that rule.

The second concerns your contract with Anthropic. If your company has a BAA with Anthropic, EFS is not currently available for your organization as a platform on Amazon Bedrock. The two agreements therefore have different effects: a cloud provider BAA leaves the PHI ban in place, while an Anthropic BAA currently rules out EFS for the organization on Bedrock.